A freelance translator named Tomasz has spent an evening trying to buy Claude as a birthday present for his sister. He cleared his browser cache, switched laptops, and even considered opening a second account, convinced that something in his settings was broken.

Nothing is wrong with his setup. Tomasz is trying to buy a Claude gift subscription, and these are currently unavailable to purchase. The unavailability applies to all accounts, so there is nothing for him to fix on his end. A second account would meet the same limit as the first, since no account can buy a gift at this time. Anthropic doesn't yet have a date to share for when purchasing will be available again.